**Q: When a session crashes on one of our Claude Code self-hosted runners, is the runner's own log all I get, or is there something per session?**

There is a per-session log: each session's child process writes a separate debug log. When a session fails, the runner surfaces the tail of that log alongside the session in claude.ai/code.

The runner also keeps a failed session's log on disk and prints its path in the runner log. The exception is a runner started with `--remove-session-state`, which doesn't keep the file or print a path. Self-hosted environments, which run Claude Code cloud sessions on runners inside your network, are in public beta on Team and Enterprise plans.